**One loop, three outcomes per desktop action**

Each desktop action Claude requests ends up run successfully, run with an exception, or skipped after an earlier failure. Success stores the handler's output, an exception stores `f"Error: {err}"`, and a skip stores the not-executed text. Here `computer_calls` holds the turn's computer `tool_use` blocks and `handle_computer_action` is your action dispatcher.

```python
tool_results = []
failed = False
for block in computer_calls:
    result = {"type": "tool_result", "tool_use_id": block.id, "toolset_name": "computer"}
    if failed:
        result["content"] = "Not executed: an earlier computer action in this turn failed."
        result["is_error"] = True
    else:
        try:
            result["content"] = handle_computer_action(block.name, block.input)
        except Exception as err:
            result["content"] = f"Error: {err}"
            result["is_error"] = True
            failed = True
    tool_results.append(result)
```

The boolean `failed` controls this Python pattern for the Claude API's `computer_toolset_20260801`.